The `ant` terminal in the self-hosted Claude Managed Agents quickstart is a second shell, opened in the `compose` directory and reserved for the `ant` CLI. It exports `ANTHROPIC_BASE_URL=http://127.0.0.1:8400` and sets `ANTHROPIC_API_KEY` to the server API key. Docker Compose commands stay in the first terminal. Should `docker compose up` run in the `ant` terminal, Compose hands both exported variables to the server. The server's base URL then points at its own address, so it calls itself instead of the Claude API.